**Resolving a pending Zoom user when `user.activated` fires**

Once Zoom sends a `user.activated` event, code that was waiting on that user can continue. The Zoom plugin's example finds the user's ID at `payload.object.id` in the request body, which also carries `event`. When that ID has an entry in the `pendingUsers` Map, the example cancels its timeout, deletes the entry and settles the promise:

```javascript
pending.resolve({ ...pending.user, status: 'active' });
```

Whether or not the event or the user matches, the response is `res.status(200).send()`. The code lives in an Express handler at `POST /webhooks/zoom`, from the Zoom plugin in Anthropic's knowledge-work-plugins repository.